Cash-flow ladders, stress scenarios, survival horizon, intraday liquidity and funding concentration are among the liquidity-risk topics that one Claude marketplace skill covers, according to its listing. The same description adds the liquidity coverage ratio (LCR), the net stable funding ratio (NSFR) and the classification of high-quality liquid assets (HQLA). All of these belong to the functions run by `pyvar-liquidity-risk`, the skill included in the Pyvar Liquidity Risk plugin.